**Q: When Claude picks several products for my MCP app's carousel, I'd love users to see why each one was chosen without hunting through the chat. Is there a recommended way to do that?**

Give each item a `note` field. The carousel patterns in the widget-templates reference of the `build-mcp-app` skill (mcp-server-dev plugin, anthropics/claude-plugins-official) put Claude's reasoning in each item this way and render it as a small callout on the card, which gives users the "why" inline. The reference lists it among the patterns that tested well. The carousel template styles the callout as small grey text with an orange left border:

```css
.note { font-size: 12px; color: #666; border-left: 3px solid orange; padding: 2px 8px; margin: 8px 0; }
```